While adding a feature to Anthropic's Rust SDK, a contributor writes a small constant that two internal modules need. Exporting it would save a few lines, and he reasons that nobody will notice an undocumented name. The CLAUDE.md file of the anthropic-sdk-rust repository rules this out. Anything a user can reach without going through a private or internal name counts as public, documented or not. New things therefore start private and are made public on purpose.

The reason is cost over time: every public name has to be supported from then on. A constant, an option or a helper (hand-written code built on the generated client) stays private when only the SDK uses it, even if exposing it would be convenient. His constant stays private unless users need it.